**`prompt_id` in the Claude Code status line JSON**

`prompt_id` is a UUID in the JSON that Claude Code sends to a status line script, and it identifies the user prompt currently being processed. The field appears only after the first user input, so it belongs to the group of keys that can be absent from the object rather than `null`.

```json
"prompt_id": "550e8400-e29b-41d4-a716-446655440000"
```